**I switched my Cowork storage folder in Claude Desktop's Settings. Everything moved, so I can trash the old folder to free up disk space, yes?**

Hold off, because the files were copied rather than moved. When you change the storage folder in Settings, Claude Desktop copies your files to the folder you chose. The old folder keeps its files, and any Cowork project that has a folder there continues to use that old location. Deleting it would remove a folder that those projects still work from. Check which of your projects have a folder inside the old storage folder, and keep it for as long as you need them.